**Q: Channel or workspace: which is less disruptive for rolling out a new Claude Tag guest policy during work hours?**

Either can end running sessions, and the difference is timing. Changing `guest_policy` on a channel can end that channel's running sessions, even when the change comes through Set Up Slack Channel. They end in the background, and the API response doesn't wait for them, so a successful response doesn't mean that they've all finished ending.

A workspace change ends no session immediately. In a channel that inherits the workspace's policy, however, a session can end the next time it receives a message, so the effect may appear later and one session at a time. This applies to the Claude Tag API, a beta for Claude Enterprise organizations only.